A lab head on Claude's Team plan wants a project manager to look through protein structures and tables from a Claude Science chat. The project manager has never set up Claude Science, and the lab head assumes she must walk him through adding it first.

That step can be skipped. On Team and Enterprise plans, people in the same organization can explore figures, tables, protein structures and other results from a shared chat in interactive viewers. They don't need to add the **Claude Science** plugin, as long as the organization makes the plugin available to them.

She shares the chat and he opens the results. On these plans the viewers need **Artifacts** on, which an Owner checks under **Organization settings > Artifacts**.